"Technically public" internals of the Anthropic Go SDK are parts of the library that outside code can reach but that aren't intended or documented for external use. Backward-incompatible changes to them may be released as minor versions, even though the package generally follows SemVer (semantic versioning). A Go application for the Claude API that builds on such internals can therefore break on a minor release.